**Downsides of Claude's extended thinking? Or is it a free upgrade?**

It is not free. Extended thinking, the feature that lets Claude reason through a problem before giving its final response, has one clear benefit and two clear costs.

The benefit is better accuracy on complex tasks. The first cost is money: you pay for all thinking tokens, so the reasoning adds to your bill. The second is latency: thinking takes time, so the response arrives later.

Whether that trade makes sense depends on your task. Use your evaluations to see if the accuracy gain is large enough to justify the extra tokens and the longer wait.